**Availability of the Claude bash tool: four common questions**

The bash tool is an Anthropic-provided tool for the Claude API. With it, Claude names shell commands and the developer's application runs them. These questions tend to come up before any code is written.

*Which version string goes in the request?*
Use `bash_20250124`. It is the current version, and the tool's status is stable.

*Is it limited to Anthropic's own API?*
No. The tool is stable on each of these platforms:

- Claude API
- Amazon Bedrock
- Amazon Bedrock (bedrock-runtime)
- Claude Platform on AWS
- Claude Models on Google Cloud (Anthropic managed)
- Claude Models on Google Cloud (Google managed)
- Microsoft Foundry

*Which models support it?*
Grouped by name, the supported model IDs are:

| Family | Model IDs |
| --- | --- |
| Fable | `claude-fable-5-2`, `claude-fable-5-1`, `claude-fable-5` |
| Mythos | `claude-mythos-5-2`, `claude-mythos-5-1`, `claude-mythos-5`, `claude-mythos-preview` |
| Opus | `claude-opus-5-6`, `claude-opus-5-5`, `claude-opus-5`, `claude-opus-4-8`, `claude-opus-4-7`, `claude-opus-4-6`, `claude-opus-4-5-20251101` |
| Sonnet | `claude-sonnet-5-6`, `claude-sonnet-5-5`, `claude-sonnet-5`, `claude-sonnet-4-6` |
| Haiku | `claude-haiku-5-5`, `claude-haiku-4-5-20251001` |

*Do I have to write an input schema for the model I pick?*
No `input_schema` is supplied for the bash tool. It is described as schema-less because the schema for its inputs is built into Claude's model. That also means a developer cannot modify it, so the application is written to accept the inputs Claude already knows how to send.